Why does the billing service round amounts the way it does? A new hire at a subscription software company asks around, but the engineer who chose that approach has moved on, and the coding agent she starts up each morning knows nothing about the choice either.

Shared team context is the CodeRabbit capability meant for this situation. CodeRabbit, a code review platform powered by Claude, keeps persistent records of three things: decisions, conventions and the intent behind past pull requests (PRs). Its Claude Marketplace listing says that these records keep every engineer and agent aligned across sessions and codebases. The records therefore serve both audiences in the new hire's problem, the people who join a team and the agents that begin fresh sessions, and they are not limited to a single codebase.